`span.model_request_start` is the first event of each model request in a Claude Managed Agents (beta) turn. With `agent.message` previews enabled and a turn that completes normally, the order for every request is:

1. `span.model_request_start`
2. `event_start`
3. `event_delta` events, one for each text fragment
4. The buffered `agent.message`
5. `span.model_request_end`

Ahead of all of this, the turn itself opens with `session.status_running`, which occurs a single time.